**I've been working through a few Claude Academy lessons and got curious. Am I right that Anthropic expects the lessons to get more tailored to each person as Claude improves?**

Yes, that matches what Anthropic said. Its August 20, 2026 post about Claude Academy, the company's educational resource for learning to use AI, stated that as Claude becomes more capable, Anthropic anticipates that "new opportunities for personalized and interactive learning will emerge." This was an expectation about the future, and it was tied to gains in Claude's capability. Anthropic also said it was excited to partner with its users to shape the future of Claude Academy. Earlier in the post, the company said it believes today's Claude Academy experience "is the most rigid it'll ever be."